# Code review: registering `add_item` in an MCP App view

This TypeScript excerpt is from the script of an MCP App view, the rendered UI of the app inside Claude. It uses `@modelcontextprotocol/ext-apps` 1.7.0 or later and tries to register an app tool, a tool that Claude calls to change what the view shows.

```ts
import { App } from "@modelcontextprotocol/ext-apps";
import { z } from "zod";

const app = new App({ name: "Shopping list", version: "1.0.0" });
app.connect();

app.registerTool(
  "add_item",
  { title: "Add item", inputSchema: { name: z.string() } },
  // remainder omitted from this excerpt
);
```

**Comment 1: order of calls.** This `App` declares no `tools` capability, and its first `app.registerTool` call runs after `connect()`. The MCP Apps SDK throws `Client does not support tool capability`, followed by `(required for tools/call)` or `(required for tools/list)`. Setting `onlisttools` or `oncalltool` on such an `App` throws the same error. Move the registration above `app.connect()`, or change the constructor:

```ts
const app = new App(
  { name: "Shopping list", version: "1.0.0" },
  { tools: { listChanged: true } }
);
```

**Comment 2: the input schema.** `{ name: z.string() }` is the shape that server tools take. It is a plain object, and `app.registerTool` can't convert plain objects; raw JSON Schema fails the same way. The view then responds to `tools/list` with an error, which hides every other tool in the view from Claude too, so one bad schema affects tools that were written correctly. Pass a schema object from the schema library (zod 4.2 or later is one option), or switch to the `onlisttools` and `oncalltool` handlers if you want to write JSON Schema yourself.